**Q: My coding agent feels fine early on, but hours into a session there's a noticeable wait before Claude begins answering. Could resending the history be part of it?**

Yes, it could. A coding agent might make hundreds of requests in a single session, and without message threads each of those requests resends every earlier message and tool result. Anthropic says that once a conversation reaches hundreds of thousands of tokens, resending all of it adds time before Claude starts responding. Message threads, a Messages API feature that Anthropic announced in public beta on November 2, 2026, targets this delay. The agent sends only what is new since the last turn, which reduces time to first token (TTFT), the wait before the response begins.